# Administrator briefing: Claude Code 2.1.285

Four changes in version 2.1.285 of Claude Code affect people who manage settings, seats, cloud environments and developer machines.

**Sandbox policy.** An admin-required sandbox can't be widened or switched off by project settings. The release also barred project settings from swapping out the proxy behind a managed deny list, adding to a strict allowlist, or reopening reads that managed settings deny.

**Seats for Claude Tag.** The release added direct messages with Claude in Claude Tag for members who meet two conditions. They hold a Standard or Usage-Based Chat seat on an Enterprise plan, and they also have Cowork. A seat that includes Claude Code is no longer required.

**Cloud environments.** The behavior of this variable changed for cloud sessions:

```
MCP_DISCOVERY_CACHE=1
```

The change applies when the variable is set in the cloud environment's variables rather than in a settings file. Set that way, it reuses the tool lists of your connectors after a session restart. Other MCP servers, which also supply tools to Claude, are no longer cached and connect at startup.

**Git on developer machines.** On macOS and Linux, the `/ultrareview` review command needs git 2.31 or newer to upload a local repository. Checkouts created with `--separate-git-dir`, which had been uploaded with an older method, are refused as of this release.